**Q: Picture a data-cleanup agent on Claude Opus 5.6 that runs tool after tool without a word for the user. The run is already underway. Do I just wait it out?**

No, your application can step in while the task is running. Send Claude Opus 5.6 a turn-scoped system message that asks for a progress update, which is a short note that Claude writes between tool calls. Anthropic's example "Reminding a quiet agent to send progress updates" shows this approach.

Check that you can read the note once it's written. On Claude Opus 5.6, updates are `thinking` blocks, and the default `display` value, `"omitted"`, leaves them empty. Setting `display: "updates"` with the `thinking-display-updates-2026-08-18` beta returns their text. Progress updates are in beta on the Claude API.